# How to Build the Dashboard for a Monthly Marketing Report

This how-to follows the performance-report skill in Anthropic's marketing plugin, from the GitHub repository anthropics/knowledge-work-plugins. The plugin installs with two commands:

```bash
claude plugin marketplace add anthropics/knowledge-work-plugins
claude plugin install marketing@knowledge-work-plugins
```

**Place the dashboard.** In the skill's seven-part monthly template, the key metrics dashboard is part 2, a table comparing each metric month over month and against target. It comes after the 3-5 sentence executive summary. After it come the channel-by-channel performance summary, campaign highlights and results, what worked and what did not (with hypotheses), recommendations and next month's priorities, and budget spend vs. plan.

**Choose the lead metrics.** Put first the metrics that map to business objectives, not vanity metrics.

**Show movement.** Display trends over time instead of only a point-in-time snapshot.

**Add comparison context.** Give readers the prior period, the target and a benchmark.

**Group the rows.** Organize metrics either by funnel stage or by the business question they answer.

**Color the status consistently.** Green means on track, yellow means at risk, and red means off track.

**Limit the size.** The dashboard stays on one page or one screen, and further detail moves to an appendix.

**Set the refresh rate.** The skill's rule is that update cadence should match decision cadence. Its two examples are real-time updates for paid and weekly updates for content.